**`io.modelcontextprotocol/ui`: the MCP Apps (UI) extension identifier**

`io.modelcontextprotocol/ui` is the extension identifier for the MCP Apps (UI) extension of the Model Context Protocol (MCP). In schema version 2026-07-28, a client uses it as a key in the `extensions` field of `ClientCapabilities`, the interface for capabilities a client may support. The settings object can carry a `mimeTypes` array:

```json
{
  "extensions": {
    "io.modelcontextprotocol/ui": {
      "mimeTypes": ["text/html;profile=mcp-app"]
    }
  }
}
```